**Writing a step in a Claude skill**

Each step in a skill's instructions can tell Claude what happens, show how to run it, and say what success looks like. In practice that means a numbered heading such as `### Step 1: [First Major Step]`, an explanation, a command in a bash code block (the sample is `python scripts/fetch_data.py --project-id PROJECT_ID`), and a line beginning "Expected output". This numbered-step pattern makes up the Instructions part of the SKILL.md template that Anthropic recommends in "The Complete Guide to Building Skills for Claude".